Marta translates legal contracts on a MacBook and likes to give one window the whole screen while she works. In most of her Mac apps she presses the same key combination without thinking, and she wanted Claude Desktop to respond to it too instead of making her reach for the mouse.

Claude Desktop gained this in v1.28929.0, released on 2026-08-11. That version added the standard macOS full-screen keyboard shortcut, so the keystroke Marta already knows from other Mac apps works in Claude Desktop as well. The same release put an Enter Full Screen and Exit Full Screen item in the View menu, for anyone who prefers a menu to a shortcut. Marta needs to run Claude Desktop v1.28929.0 or later on her Mac, and then she can use either route.